**`CMA_MAIL__PASSWORD` and `mail.username`: two places, one pair**

`CMA_MAIL__PASSWORD` is the environment variable that supplies the mail password to a self-hosted Claude Managed Agents server, while the user name is the `mail.username` setting. Each triggers an error when it appears alone. For `mail.username is set and the mail password is not`, set the variable or remove `mail.username`. For `the CMA_MAIL__PASSWORD environment variable is set and mail.username is not`, set `mail.username` or remove the variable. Restart the server after either repair.